**Q: Our organization pushes Claude Code policy from more than one managed source. Where exactly should `desktopMcpServersListScope` live?**

Put it next to your lists. `desktopMcpServersListScope` is the managed-only setting that tells the Claude desktop app (v6.28899.2 or later) where to check user-added MCP servers against your `allowedMcpServers` and `deniedMcpServers` lists. Set it in each managed source that contains those lists, and give it the same value in every one. The exception is a Claude apps gateway policy, where you leave the key out even if that policy holds the lists. Don't add the key to any source that has no lists in it.